# How to handle a terminated subscription in MCP Events

In the MCP Events extension (SEP-3415, created 2026-10-05), a server ends a subscription for one of these reasons: the principal's access was revoked, the event type was removed, or the event type changed incompatibly. The principal is the same MCP principal that authorizes tools.

**1. Write one parser for the error.** Every delivery mode nests an `error` of the same shape in its termination signal, with an integer `code`, a string `message` and an optional `data` object.

**2. Recognize the push signal by its method name.** On an `events/stream` request the server sends:

```json
{"jsonrpc":"2.0","method":"notifications/events/terminated","params":{"error":{"code":-32024,"message":"Forbidden","data":{"reason":"Access revoked"}},"_meta":{"io.modelcontextprotocol/subscriptionId":1}}}
```

The parameters cannot distinguish it from `notifications/events/error`, which has an identical shape but concerns one failed event. The value of `io.modelcontextprotocol/subscriptionId` in `_meta` may be a string or an integer.

**3. Recognize the webhook signal by its `type`.** The server POSTs a signed envelope to the callback URL:

```json
{"type":"terminated","error":{"code":-32024,"message":"Forbidden","data":{"reason":"Access revoked"}}}
```

**4. Watch for the poll signal.** It is a JSON-RPC error response to the next `events/poll` request.

**5. Clean up.** On `notifications/events/terminated`, a client SDK SHOULD drop the subscription and tell the application.

**6. Do not expect a webhook refresh to revive anything.** The terminated subscription is gone, so a later refresh counts as a fresh subscribe. It returns `Forbidden` if whatever caused the termination is still in effect.